# Design note: failure handling for concurrent tool calls (Messages API, Python)

**Context.** Our script receives Claude responses with several `tool_use` blocks, which are requests to run a tool, and answers each with a `tool_result` block. This note records how calls are executed and how failures are reported.

**Decision 1: which calls run concurrently.** The present tools look up project status, site weather and permit state. They only read data and none depends on another, so running them at the same time is usually safe. If we add tools that change data, or tools that must go in a set order, we will revisit this, because running those one after another might be better.

**Decision 2: failures become results.** Concurrent execution allows partial failure: the permit lookup can fail while the other two succeed. An exception that nothing catches would halt the loop and throw away the two good results. We therefore catch the exception and report the failure to Claude.

**Decision 3: the shape of an error.** No special block type is involved. A failure is an ordinary `tool_result` whose content is the error message, with `is_error: true` added. The message must cover two things: what went wrong, and what Claude should try next. An example with illustrative wording:

```json
{"type": "tool_result", "tool_use_id": "toolu_03",
 "content": "get_permit_state failed: no permit with that ID. Check the permit ID and call again.",
 "is_error": true}
```

**Decision 4: handler return type.** The `content` of a `tool_result` is either a string or a list of content blocks. Our handler functions, the Python functions that do each tool's work, return strings, which can be placed in `content` directly.